Amara is building her first bundle of a skill and a hook for Claude Code. To test it, she has been maintaining a throwaway catalog file, installing from it, editing, and installing again. The ceremony is slower than the edits.

During development she can skip the catalog. Her bundle is a plugin, a directory of components that Claude Code loads as one unit, and the `--plugin-dir` flag loads a plugin straight from its folder with no marketplace involved. She points the flag at the folder holding her work.

A marketplace, meaning a repository or directory with a `.claude-plugin/marketplace.json` file that lists plugins, becomes useful later. It is one way to share the finished plugin, since other people can add it once and install by name. Until then, `--plugin-dir` is the route for a plugin still being written.